A header saying "1 variant" when both a baseline and one further variant were run signals a naming problem in the full eval report viewer of the claude-api skill. No warning appears, because the unrecognized variant directory is simply left out. To bring the missing variant back, give its directory an accepted name and build the report again. The accepted names are `baseline` and the pattern `v<N>`.